A developer tools startup uses Claude for two jobs: tagging incoming bug reports, and running an agent that fixes code across many files. Both share one request template, and tagging feels slow and expensive for so simple a task. The effort parameter in the Claude Messages API, which sets how many tokens Claude spends, should be matched to each job separately. `low` suits simple or speed-sensitive tasks and can cut response times and costs significantly, so the tagger gets `output_config={"effort": "low"}` in its Python SDK call. Agentic coding and complex reasoning gain from higher levels, so the code-fixing agent gets a level such as `high`. The trade is capability against speed and price: lower levels give up some capability, while higher ones spend more tokens for more of it.